**Running a regulatory feed check on free feeds alone**

A team with neither TR nor CourtListener can still check regulatory feeds, because the baseline consists of free feeds such as the Federal Register API. Paid feeds are an optional addition that brings more depth. Needing either of those two services is listed among the things that the `reg-feed-watcher` skill does not do, in the regulatory-legal plugin of Anthropic's claude-for-legal GitHub repository.